Tomasz, a freelance translator, heard from a colleague that Cowork has ready-made add-ons, but he can't find where to look through them. He has been searching the web for download links instead.

The add-ons are plugins, packages that extend what Claude can do, and they have their own page in Cowork. Tomasz opens **Customize** in the sidebar, then selects **Plugins**. Browsing, installing, and uploading plugins all happen on this **Plugins** page. Selecting **Discover** shows the plugins that are available. The default marketplace is Anthropic's official catalog, so he has a place to browse without setting anything up. If his colleague's plugin lives in a different marketplace, Tomasz can add that marketplace by its URL.